**Ambiguity and tool calls as deciding factors in a model choice**

Better navigation of ambiguity in large context windows, along with better tool calls in complex workflows like calendar management and natural language conditions, is what set Claude models apart in one company's evals and use cases. The assessment comes from Luiz Scheidegger, Head of Engineering at Lindy, speaking in an Anthropic case study. Following extensive evaluation, his AI agent company settled on Claude as its default, and Claude Sonnet 3.5 is the version Lindy implemented as the default for its agents.